`stream_voice_assistant_websocket.py` is the WebSocket voice assistant in the ElevenLabs <> Claude cookbook, in Anthropic's claude-cookbooks repository. It starts with this command:

```bash
python stream_voice_assistant_websocket.py
```

The user presses Enter to start recording, speaks a question into the microphone, and presses Enter again to stop. The assistant responds with natural speech. From there the user can repeat the cycle or press Ctrl+C to exit.